**How to Prepare a Feature Risk Assessment for Circulation**

These steps follow the `feature-risk-assessment` skill in the product-legal plugin of Anthropic's claude-for-legal repository. Several of them depend on the plugin's configuration file:

```
~/.claude/plugins/config/claude-for-legal/product-legal/CLAUDE.md
```

1. **Confirm the form.** The assessment should stand alone and run 2-4 pages. It is meant to be read by a person who then decides, so it should not take the shape of a slide deck or a memo to file.

2. **Put the work-product header at the top.** The skill tells Claude to prepend the header found under `## Outputs` in the configuration file. The header differs by user role, which is covered under `## Who's using this`.

3. **Save it in the configured place.** The Launch review process in the same file says where review docs go, and Claude is told to save the assessment there.

4. **Verify the citations before a decisionmaker receives it.** The skill warns that any cases, statutes, regulations or enforcement actions in the assessment were generated by an AI model and have not been verified against a primary source. The warning applies especially to the Regulatory landscape and Precedent sections. Look each one up in a legal research tool (Westlaw, CourtListener or your firm's research platform) and check accuracy, good law status and current enforcement posture. The skill gives its reason: "A risk assessment built on a fabricated enforcement action is worse than no assessment."

5. **Handle wider sharing with a separate copy.** If anyone outside the privileged loop will see the document, for example on a broadly-shared ticket, the work-product header is dropped from that externally-facing copy only. The privileged original is kept in the matter file.